**`region` in a `zoom` call is measured on the full screenshot**

`region` is the field of a `zoom` call that gives two corners of an area of the screen. In the beta computer toolset of the Python and TypeScript SDKs, both corners are pixel positions in the screenshot your driver returns, exactly like `coordinate` and `start_coordinate`. The SDK hands all of these values to your methods without altering them. Returning a zoomed image doesn't switch reference frames: with a supported model such as `claude-opus-5-6`, the points that follow still address the full screenshot.